**True or false? Five checks on Linked billing test users**

These statements concern Linked billing apps, a beta feature of Claude Platform managed from the OAuth apps page in the Claude Console. Test users are the people allowed to link their organizations before an app is live.

**1. Clicking Add is the last step in adding a test user.** False. On the **Settings** tab, under **Who can link**, you enter each Claude account's email address in the **Test users** list and click **Add**, and then you click **Save changes**.

**2. Removing a test user also ends with Save changes.** False. You delete the address and click **Remove** at the prompt, with no save afterward. Saving matters beforehand: the Console won't remove a saved test user while the tab has unsaved changes, so click **Save changes** or **Discard** first. Be aware that removal ends all connections the person approved, which during a live app's change review can include a customer's organization.

**3. `Name@example.com` matches an account registered as `name@example.com`.** True. Letter case is ignored. A plus suffix is not: `name+test@example.com` is a different address.

**4. An organization with two apps shares 10 test user slots between them.** False. Each app has a separate list, and each list holds up to 10 people.

**5. Anthropic reviews every app before customers can link.** False. The usual path out of testing is to prove your domain, publish the app and go through Anthropic's review, after which any eligible customer can link. An app skips the review when Anthropic invoices its organization for API usage.